A newly hired systems administrator at a food distributor is told on her second week to get the company's AI desktop app out to all staff through its cloud provider. She doesn't know where to begin.

For Claude Desktop on AWS, Google Cloud, or Microsoft Foundry, Anthropic's June 22, 2026 announcement offers two starting points. The first is the deployment guide for admins, which walks through three topics: SSO (single sign-on with employees' work accounts), policy templates, and pre-rollout validation. The templates are exported from the setup UI and pushed through Intune, GPO, or Jamf. Validation means testing connectors, confirming which Claude models the provider serves, and verifying the connection before rollout.

The second is to contact the company's account team, and Anthropic says it will help plan the rollout.